One minute of warning came before an automatic restart, beginning with the release of 2026-12-08. The case it covered was an overdue update: Claude Desktop restarted itself to install it, and a notification appeared sixty seconds ahead of that restart. The version that introduced this notice as a general change was Claude Desktop v18.57950.1.